Forty people at a logistics firm are supposed to use the same set of workflow instructions in Claude. The IT administrator doesn't want each of them downloading and uploading a folder by hand, and she dreads chasing everyone whenever the instructions change.

Organization-level skills address this. A skill is a folder of instructions that teaches Claude a workflow, and according to Anthropic's "The Complete Guide to Building Skills for Claude," admins can deploy skills workspace-wide, a capability that shipped on December 18, 2025. The guide lists two properties of organization-level skills: automatic updates and centralized management.

The individual route, as the guide described it in January 2026, has each user download a skill folder and upload it to Claude.ai or place it in the Claude Code skills directory. With organization-level skills, the administrator deploys the skill across the workspace and manages it centrally.